**Migration note: adding evidence to a schema-based extractor on the Claude API**

Our product-sheet extractor sends documents to `claude-opus-5-6` through the Messages API and uses structured outputs, which constrain the reply to a JSON schema through `output_config.format`. Editors now want to see the passage behind every value. The citations feature supplies that, but adopting it changes the design.

**The schema parameter has to go.** A request that enables citations on any `document` or `search_result` block and also includes `output_config.format` is rejected with a 400 error. The deprecated `output_format` parameter triggers the same error. Citations are interleaved with the text of the reply, and a strict JSON schema doesn't allow that.

**A JSON-only prompt is a poor substitute.** An instruction such as "Return only a JSON object, no other text" doesn't produce an error, whether it sits in the user prompt or the system prompt. The request succeeds, but the response might contain few citations or none. Both prompts need to be searched for leftover wording of this kind.

**The replacement is one line per field.** The new prompt reads:

```text
Extract these fields from the document: product_name, weight, material.
Answer with one line per field in the form "field: value", and cite the document for each line. After the colon, write only the value, with no explanation or quotation.
```

Our code then turns the lines into structured records.

**Validation moves into our code.** The API guarantees neither that each field has a value nor that each value has a citation. Before saving a record, the extractor confirms that `product_name`, `weight` and `material` each have a value and at least one citation, and sends incomplete records to an editor.